While setting up a Zoom App on his laptop, Rafael, a freelancer who builds tools for fitness studios, reaches a setting that asks which hosts the app is allowed to use. He is about to paste in his full tunnel address.

That setting is the Domain Allow List, found on the app's Feature tab in Zoom Marketplace. The Debugging Guide in the `zoom-apps-sdk` skill of the Zoom plugin for Claude gives two entries for local development:

- `xxxxx.ngrok.io`, the host of his ngrok HTTPS tunnel, written with no protocol
- `appssdk.zoom.us`, if the app uses the CDN

So Rafael drops the `https://` prefix before saving the first entry. He adds the second entry only if his app uses the CDN. On ngrok's free tier the host changes on every restart, so the first entry has to be updated each time.